pypdfium2 is a Python binding for PDFium, the PDF library from Chromium, and it comes under an Apache/BSD license. The advanced reference of the PDF skill in Anthropic's anthropics/skills repository (`skills/pdf/REFERENCE.md`) calls it "excellent for fast PDF rendering, image generation" and says that it serves as a PyMuPDF replacement. In Python code it is imported under a short alias:

```python
import pypdfium2 as pdfium
```